While reviewing a pull request for a real-estate listing writer, a developer finds the string `claude-opus-5-5` hard-coded in three files. Nobody on the team can say how such names are structured or how they relate to versions of a model, and a code comment reads only "works, don't touch."

That string is a model ID, the identifier for Claude Opus 5.5 on the Claude API. The Claude Platform page "Model IDs and versioning" explains how model IDs, aliases, and pinned snapshots work, so it is the reading that replaces the comment:

https://platform.claude.com/docs/en/about-claude/models/model-ids-and-versions

The ID also depends on the platform. Claude Opus 5.5 is `claude-opus-5-5` on the Claude API, Microsoft Foundry, Claude Platform on AWS, and Claude Models on Google Cloud (both Google managed and Anthropic managed). It is `anthropic.claude-opus-5-5` on Amazon Bedrock and `global.anthropic.claude-opus-5-5` on Amazon Bedrock (bedrock-runtime).